Trainers at a language school click links in an internal tool to review example conversations their colleagues had with Claude. One link fails with this 404 from the Claude Compliance API (type `not_found_error`):

```text
Chat conversation not found: 'claude_chat_01H5CWunD7RpVJ5bHa8RCkja'
```

Three explanations are possible. An earlier Compliance API call may have hard-deleted the chat, the organization's retention policy may have removed it, or it may belong to an organization that the calling key cannot read. A teacher deleting it in claude.ai is not among them, since such chats stay readable.

To verify the ID, query the Activity Feed (`GET /v1/compliance/activities`) and pass `claude_chat_created` or `claude_chat_viewed` to the `activity_types[]` filter. If a recent activity names the chat and the read still fails, the chat was hard-deleted, through the API or by retention-policy expiry, or it lies outside the key's scope.